A site reliability engineer builds a dashboard of his company's Claude agent setups and is puzzled that one he archived last week still shows as active.

The reading is correct. In the Anthropic Terraform provider (`anthropics/anthropic`, public beta), the `anthropic_beta_deployment` data source exposes a read-only `status` attribute, the computed status of a Claude Managed Agents deployment. It takes only two values, `active` and `paused`. An archived deployment reports `active` with `archived_at` set. That second attribute holds the time the deployment was archived and is null if it has not been archived. To tell the cases apart, his dashboard has to check `archived_at` as well as `status`:

```hcl
output "is_archived" {
  value = data.anthropic_beta_deployment.ops.archived_at != null
}
```